A sales team that wants Claude to follow its own methodology, stages, and templates can configure prebuilt skills rather than begin with nothing, and it can add its playbooks, plays, and qualification framework on top. Six tasks have skills ready to use: forecasting, pipeline review, competitive intelligence, call summaries, call prep, and account research. Anthropic packages these skills as Claude's Sales plugin.